**The `read:project_tags` scope**

`read:project_tags` is the scope that an Admin API key must have to call List Project Tag Keys (`GET /v1/organizations/apps/project_tag_keys`) in the Claude Admin API. The accepted credential for this endpoint is an organization-level Admin API key that carries this scope. With it, a caller can list the organization's project tag keys, the names used in a project's `tags`. The Admin API for project tags is in beta for eligible Claude Enterprise organizations.